**Q: We're pinned to an older Java SDK, below 3.3.0, and can't bump it this sprint. Any way to list user profiles on Claude Models on Google Cloud (Anthropic managed)?**

Yes: call the organization-level base URL. Java clients before 3.3.0 fail because they send user profile calls to the workspace URL. Your two working routes are the latest SDK client or the organization-level base URL.

The same fault affects Python before 2.3.0, PHP before 1.3.0, TypeScript `@anthropic-ai/google-cloud-sdk` before 1.1.1 and C# `Anthropic.GoogleCloud` before 1.0.1.

Listing is one of four supported operations on Claude Models on Google Cloud (Anthropic managed), along with create, retrieve and update. Delete is not documented for this platform.